**Why the running jobs are missing from the list**

A data engineer names his nightly loads with a common prefix, `nightly-`. He asks Amazon Redshift for them and sees only completed ones, although he knows two are still running.

The explanation is in how the Amazon Redshift Data API's `ListStatements` action filters, as documented in the redshift-api skill reference of Anthropic's claude-tag-plugins repository. When `Status` is omitted, only finished statements come back. The accepted values are `SUBMITTED`, `PICKED`, `STARTED`, `FINISHED`, `FAILED`, `ABORTED` and `ALL`, so `ALL` shows everything:

```json
{"StatementName": "nightly-", "Status": "ALL", "MaxResults": 50, "Database": "dev", "ClusterIdentifier": "my-cluster"}
```

`StatementName` matches by prefix, and the match is case-sensitive, so `Nightly-` would not find these loads. `MaxResults` ranges from 0 to 100. If the response includes a `NextToken`, he passes it in the next request to fetch the following page.